**`agent.tool_result` and `user.custom_tool_result` as skip signals**

`agent.tool_result` and `user.custom_tool_result` events help a client decide which pending tool calls to leave alone after reconnecting to a paused Claude Managed Agents (beta) session. If a call's session thread already shows either event for that call, and you didn't send it, skip the call. Skip it as well if the session thread has terminated. The calls to check come from `stop_reason.event_ids` on the latest `session.status_idle` event.